# Design note: version-gated options of `claude plugin install`

**Context.** A provisioning script for developer machines installs Claude Code plugins. The base command, `claude plugin install <plugin>`, pulls from a marketplace the user already has and writes at `user` scope unless `--scope` says `project` or `local`. Two options shorten the script, and each carries a version condition.

**Supplying settings with `--config <key=value>`.** A plugin's manifest can declare `userConfig` options. The flag sets one option per use, so several options mean several flags. A dotted key, `<server>.<key>`, targets something different: a setting that a bundled MCP server declares in its own `user_config`, where the server ships as a bundle file inside the plugin. Only this dotted form needs Claude Code v2.1.285 or later.

```bash
claude plugin install <plugin> --config <key>=<value> --config <server>.<key>=<value>
```

**Adding the marketplace with `--marketplace <source>`.** From v2.1.292, one command can install from a marketplace that hasn't been added yet. Claude Code adds the marketplace first when it is missing, then installs. The plugin is given by its bare name here, not as `name@marketplace`.

```bash
claude plugin install formatter --marketplace <source>
```

| Option | Minimum version |
| :- | :- |
| `--config <server>.<key>=<value>` | v2.1.285 |
| `--marketplace <source>` | v2.1.292 |

**Checking a machine.** Running `claude plugin install --help` lists every install option that the local version supports, and `claude plugin --help` lists its subcommands. On versions before v2.1.292, the script adds the marketplace as a separate step and then installs.